# Troubleshooting refusals from the `hipaa-default` mod in Claude Code

These questions cover refusals that a mod author may meet while `hipaa-default`, Claude Code's mod for organizations under HIPAA, is active.

**What does "refused as unread" mean?** The `unread-ceiling` rule fires on `tool.check` when `isCeilingUnread` is set, meaning the call could not be matched against the deny rules in managed settings. It refuses the callers that `blocked-tool` refuses. Through the `direct-call` rule, which fires when `op` is set, both rules also reach the file and process calls of a person's mod.

**Why was an entire `Grep` or `Glob` refused?** A `Read` deny rule reaches under the folder being searched, so the whole call is refused as unread.

**Why did `file_upload` fail?** An upload to Claude in Chrome, on its own or in a `browser_batch`, or to the Desktop Browser pane, is refused when a `Read` deny covers a path. When such a rule exists and a path cannot be judged, it is refused as unread.

**Why was a `run_in_terminal` line unread?** With a deny naming `Bash`, `PowerShell`, `Read` or `Edit`, the causes are Windows, an unparseable line, or a word known only at run time. With `Read` or `Edit`, further causes are an unknown folder (as with `tab_id`), a `~` or `$` in the line, or a path that cannot be judged. Where `--disallowedTools` does not count as managed, its path entries are matched and make nothing unread.

**The mod is marked `requiredByOrganization`. Why is its `$.mcp.call` refused?** That mark alone does not count, and neither does a seat from a person's own settings. `$.mcp.call`, `$.tool.call`, `$.agent.spawn` and `$.ui.ask` pass when managed settings seated the mod in `prepend` or `append`, or its delivered copy proves, as it made the call. Calls rewritten by a hook, or made by a script or `Monitor` watch, are refused.